**MCP server checks in `claude plugin validate`**

`claude plugin validate` gained checks for MCP (Model Context Protocol) servers in Claude Code 2.1.281 (September 23, 2026).

```bash
claude plugin validate
```

The command reports three kinds of problems: `.mcp.json` entries that would be silently dropped at load, `${user_config.*}` references that have not been declared, and insecure URLs.